# Annotated code: counting one prompt under two Claude models in Python

This script uses the Anthropic Python SDK against the Claude API to count the same prompt twice. Token counting estimates the input tokens in a message before it is sent, using the tokenizer of whichever `model` the request names.

```python
import anthropic

client = anthropic.Anthropic()

messages = [{"role": "user", "content": "Can you write a formal proof?"}]

for model in ["claude-opus-4-6", "claude-fable-5-2"]:
    response = client.messages.count_tokens(model=model, messages=messages)
    print(model, response.json())
```

**The call.** `count_tokens` reaches `/v1/messages/count_tokens`, and the response carries an `input_tokens` total. That path is the only endpoint to which token counting's data handling terms apply. It is eligible for HIPAA readiness, and it is eligible for zero data retention with restrictions for Covered Models.

**The two model IDs.** Claude Opus 4.6 predates the tokenizer introduced with Claude Opus 4.7, which Claude Fable 5.2 uses. Comparing the two printed values measures the difference for this prompt.

**Where the same comparison is possible.** Token counting is offered on select models, and the platform decides the selection. Six platforms support it for the Messages API across all models:

- Claude API
- Amazon Bedrock
- Claude Platform on AWS
- Claude Models on Google Cloud (Anthropic managed)
- Claude Models on Google Cloud (Google managed)
- Microsoft Foundry

Amazon Bedrock (bedrock-runtime) is the seventh platform, and it covers just four models. Claude Opus 4.6 is one of them and Claude Fable 5.2 is not, so only half of this comparison could be made there. The client shown above is the one for the Claude API.